# Troubleshooting: adding a customer's key for Enterprise Frontier Safeguards

This entry is for platform companies on Claude Platform that register an encryption key held by one of their customers under Enterprise Frontier Safeguards (EFS, in beta).

**The exclusive-use checkbox is missing in the Claude Console.** The normal route starts on the Data retention page: follow **Add key** under **Encryption keys** and select **Use this key exclusively for one of your customers**. When the checkbox is absent, close the dialog box and switch to the Admin API.

**It is unclear how far to go in the Admin API.** Create the external key with `user_profile_id` set, validate it, and stop short of the attach step. The field's spelling depends on the SDK language:

| Language | Field |
| --- | --- |
| Java | `userProfileId` |
| PHP | `userProfileID` |
| C# and Go | `UserProfileID` |

**A returned value contains an unexpected character.** Reject it when you use the Admin API. Key values from a customer may contain only letters, digits, `:`, `/`, `.`, `-` and `_`. The `ant` CLI reads a value like `@.env` as a file name and transmits what that file contains.

**The customer isn't sure about letter case.** The marking is named `anthropic-efs-user-profile` in two clouds, and the case rule differs. On Google Cloud KMS it is a label holding the user profile ID in lowercase, set in addition to the organization label. On Azure Key Vault it is a tag holding the ID with capitals intact, set in addition to the organization tag.

**The returned details look incomplete.** Expect the key's full resource name from Google Cloud KMS. From Azure Key Vault, expect three values: the vault URI, the key name and the tenant ID.